**Q: When I publish a remote server to the MCP Registry, what exactly gets checked? I assumed it confirms that the endpoint URL is really mine.**

It checks the name, not the URL. At publish time, the MCP Registry (currently in preview) uses your authentication method to verify that you control the namespace in the server `name` field of `server.json`. The namespace is the leading part of the name, such as `com.example` in `com.example/weather`.

The Registry does not verify that you control the remote URL listed under `remotes`. That holds regardless of authentication method: GitHub, DNS and HTTP authentication all leave the URL's ownership unchecked. A published listing therefore proves who controls the namespace, and it does not prove who controls the endpoint.